**The JSON body of a cURL `/invoke` request to Claude Opus 5.6**

The body sent to Amazon Bedrock's `/invoke` path holds three fields in a basic cURL request: `anthropic_version`, `max_tokens` and `messages`. A `content-type: application/json` header accompanies it.

```json
{
  "anthropic_version": "bedrock-2023-05-31",
  "max_tokens": 1024,
  "messages": [{"role": "user", "content": "Hello, world"}]
}
```

The model is chosen by the URL. For Claude Opus 5.6 in `us-west-2`, that URL is `https://bedrock-runtime.us-west-2.amazonaws.com/model/global.anthropic.claude-opus-5-6/invoke`. The request also has to be signed with AWS credentials, and the account has to meet this model's data retention requirement.